Priya runs quality assurance for a tutoring startup whose lessons open as Zoom meetings inside its website. She has a limited test lab and needs to decide how many old browser releases to keep installed.

The browser support reference in the Meeting SDK skill of the Zoom plugin, a partner-built Claude plugin for planning, building and debugging Zoom integrations in the anthropics/knowledge-work-plugins repository, sets the window. According to it, the Zoom Meeting SDK for Web supports the current browser version plus the two before it. If Chrome 140 is current, 138, 139 and 140 are supported. If Safari 18 is current, 16, 17 and 18 are supported. Firefox 130 or Edge 130 as the current release would cover 128, 129 and 130.

Priya therefore keeps three versions of each browser and drops anything older.